**Comparison: `content` and `source` in an `anthropic_skill` file block**

In the Anthropic Terraform provider (public beta), the `anthropic_skill` resource declares each file of a Claude skill in a `file` block. The block requires `path`, the file's path in the skill, such as `"my-skill/SKILL.md"`. It then takes exactly one of `content` and `source`.

| | `content` | `source` |
|---|---|---|
| Value | The file's content as UTF-8 text | Path of a file on disk to upload |
| Example | `"- lowercase keywords\n- one clause per line\n- prefer CTEs\n"` | `"${path.module}/files/template.xlsx"` |
| Listed in `source_sha256` | No | Yes |

The documentation's inline example uses `content` for `SKILL.md`, written as a heredoc with front matter (`name` and `description` between `---` lines) ahead of the instructions:

```terraform
file {
  path    = "sql-style/SKILL.md"
  content = <<-EOT
    ---
    name: sql-style
    description: Write SQL that follows the team's house style.
    ---

    Lowercase keywords, one clause per line, CTEs over nested subqueries.
  EOT
}
```

Supporting files follow in more `file` blocks under the same top-level directory.

Binary or large files call for `source`, and state stores nothing of such a file but its SHA-256. Those hashes appear in the read-only `source_sha256` attribute, a map from each file's `path` to a lowercase-hex digest. The documentation's whole-directory example also relies on `source`. Its `dynamic "file"` block loops with `for_each = fileset(path.module, "runbooks/**")` and sets `path = file.value` and `source = "${path.module}/${file.value}"`. The directory's name must match the `name` in `runbooks/SKILL.md`.

The word `source` also names a separate, read-only attribute on the resource itself. That attribute says where the skill comes from, and it is `custom` for a skill that Terraform manages.